An architect's project folder holds drafts she can regenerate and a signed contract that cannot be re-issued. She wants Claude Cowork, which works autonomously on files in a folder she chooses, to clear out the clutter. Claude will not delete anything without asking her first, so she wonders whether a backup is overkill. It isn't. If she clicks through the wrong confirmation while skimming, the contract is gone all the same. Before starting, she should put a copy of anything irreplaceable, such as that contract or old client deliverables, somewhere Cowork cannot reach. A cloud backup works, and so does a separate folder or a drive that isn't connected. The test is simple: if the file matters and a fresh copy can't be produced, it gets backed up first.